**Q: A colleague told me the HubSpot Sales plugin for Claude is really just a contact lookup tool. Is that all it does?**

No, contact lookup is only one of seven HubSpot sales workflows that the plugin covers. The HubSpot Sales listing in the Claude plugin marketplace names them as contact import, call prep, daily brief, follow-up drafting, call logging, contact lookup and pipeline overview. Several of these go well beyond finding a record. Contact import brings data into HubSpot, call logging records what happened on a call, follow-up drafting produces personalised follow-ups grounded in deal history, and pipeline overview surfaces deals that are stalling.